The opening sentence formula in the `/kb-article` skill covers FAQ and known issue articles as well as how-to and troubleshooting ones. This skill is part of the customer-support plugin in Anthropic's knowledge-work-plugins repository and drafts knowledge base articles. An FAQ begins "[Question in the customer's words]? Here's the answer." A known issue article begins "Some users are experiencing [symptom]. Here's what we know and how to work around it." In both cases the first sentence restates the problem in plain language.